# Decision guide: which Zoom Contact Center report endpoint answers the question?

This guide draws on the Contact Center endpoint inventory in the partner-built Zoom plugin (`anthropics/knowledge-work-plugins`). It covers the seven operations of the "Reports(Legacy Reports)" tag and the two historical log operations of the "Reports V2(CX Analytics)" tag. Every call below is a GET request, and the name in parentheses is its operation ID.

**For a legacy report about agents:**
- Agent leg reports come from `/contact_center/analytics/agents/leg_metrics` (`listAgentLegMetric`).
- Status history reports come from `/contact_center/analytics/agents/status_history` (`listAgentStatusHistory`).
- Time sheet reports come from `/contact_center/analytics/agents/time_sheets` (`listAgentTimeSheet`).

**For a legacy historical report:**
- Detail reports are at `/contact_center/analytics/historical/details/metrics` (`listHistoricalDetailMetric`).
- Queue reports are at `/contact_center/analytics/historical/queues/metrics` (`listHistoricalQueueMetric`).
- Agent reports by queue are at `/contact_center/analytics/historical/queues/agents/metrics` (`listQueueAgentsMetrics`), which has no path parameter.
- The agents reports of one particular queue are at `/contact_center/analytics/historical/queues/{queueId}/agents/metrics` (`listQueueAgentMetric`), which needs the queue's ID in the path.

The last two operation IDs look alike. `listQueueAgentsMetrics` belongs to the path without an ID, while `listQueueAgentMetric` belongs to the path containing `{queueId}`.

**For historical log data, leave the legacy tag and use Reports V2:**
- Engagement logs are listed by `/contact_center/analytics/log/historical/engagement` (`Listhistoricalengagementlogs`).
- The journey of calls from Zoom Phone to Contact Center is listed by `/contact_center/analytics/log/historical/journey` (`ListhistoricalZoomphonetozcccalljourneydata`).

Before implementing the chosen call, look up its exact scopes on the Zoom API Hub operation page, because scopes are set per operation.